Whichever company an analyst is evaluating, the documents change while the shape of the request can stay fixed. Say what decision depends on the analysis, list the files to be read, and describe the outputs wanted. An opening such as "I'm evaluating Meridian Therapeutics (~$4B mid-cap biotech) ahead of their Phase III readout" supplies the decision, and "Produce a research memo and a downloadable model" supplies the deliverables. Decision, documents and deliverables together make up a good due-diligence prompt for Claude.